**How many sources each tier receives in a differentiated social studies lesson**

One source with a scaffolded analysis frame goes to below-level students, who start from something concrete or visual: a photograph, map, artifact or heavily annotated short excerpt. At-level students get 1–2 sources, leveled text or a lightly annotated primary source, along with structured questions. Above-level students handle 2–3 sources, full primary sources or complex secondary text, in an open synthesis or argument task. These three entry points, labeled Concrete/Visual, Representational/Textual and Abstract/Argumentative, come from `social_studies.md`, a reference file of the `k12-lesson-differentiation` skill in Anthropic's anthropics/k12-teacher-skills repository.